**Q: I think I spotted two different retained earnings formulas in the model-builder plugin's 3-statement-model skill. Did I read that correctly?**

You did. The skill's formula reference, `formulas.md` in Anthropic's anthropics/financial-services repository, states retained earnings (RE) twice. The core linkages summary gives the simpler form:

```
Retained Earnings:    Prior RE + Net Income - Dividends = Ending RE
```

The dedicated retained earnings schedule adds one more line:

```
Beginning Retained Earnings
+ Net Income (from IS)
+ Stock-Based Compensation (SBC) (from IS)
- Dividends
= Ending Retained Earnings
```

The difference is stock-based compensation. The full schedule adds SBC, taken from the income statement (IS), alongside net income before deducting dividends, while the summary version has no SBC term.